**Q: I looked at Zoom's write scope for Contact Center recordings, and it seems to be nothing but delete calls. Am I reading that correctly?**

You are. Zoom's classic OAuth scope `contact_center_recording:write:admin` carries the description "Manage all contact center recording information", but every API associated with it removes recordings. The classic scopes reference in the Zoom plugin for Claude (`classic-scopes.md` in the anthropics/knowledge-work-plugins repository) lists four:

- Delete a recording
- Delete engagement recordings
- Delete queue recordings
- Delete a user's recordings

No create, update or list API appears under this scope. The APIs for listing recordings are associated with the read scopes, `contact_center_recording:read` and `contact_center_recording:read:admin`.